**If my RAG answer is phrased differently from the reference, will the Cookbook's Claude judge fail it?**

Wording alone should not fail it. The grading prompt in the Claude Cookbook guide "Retrieval augmented generation", sent to Claude Sonnet 5.5 acting as judge, supplies three inputs: the question, the correct answer and the generated answer. It tells the judge to pay attention to substance and states: "Small differences or changes in wording don't matter." Two answers that say essentially the same thing are to be marked correct.

The prompt names two grounds for marking an answer incorrect. One is that the generated answer lacks a critical piece of information found in the correct answer. The other is a direct contradiction between the two. A fluent but incomplete reply can therefore fail while a paraphrase passes.